The logs for Ahmed's internal support bot show a dead end. The tool server at `/mcp` refused an unauthenticated call without a metadata pointer, the bot requested `/.well-known/oauth-protected-resource/mcp`, found nothing there, and quit.

The bot stopped one request too early. In the Model Context Protocol (MCP) specification, version 2026-07-28, an MCP client that cannot find the sub-path metadata goes on to try the root well-known URI on the MCP server:

```
GET /.well-known/oauth-protected-resource
```

An MCP server is allowed to publish its protected resource metadata (the document naming its authorization server) either at the endpoint's path or at the root. If this server chose the root, the second request returns the metadata along with the authorization server URL, and sign-in can proceed. Ahmed should add the root request as the step after a failed sub-path lookup, keeping that order.